PgBouncer 1.26 is the minimum version that self-hosted Claude Managed Agents 0.20.0 needs when its servers reach the database through PgBouncer in transaction mode. Azure's built-in PgBouncer counts as well. With an older PgBouncer in that mode, agents' sessions can end permanently. Moving to 1.26 or later ahead of the upgrade carries its own risk, because the old release can stall behind those versions. The way through is to take the servers out of transaction mode before upgrading. Pick a quiet time for that switch, as requests can fail during it.